A 400 answer from Amazon Bedrock to a token counting call had two known causes when version 2.23.0 of the Anthropic Go SDK shipped on 2026-12-16: the request named a model that Bedrock did not count tokens for, or it used a `us.` inference profile ID. Counting worked only for certain models and only by foundation model ID. This applied to both `Messages.CountTokens` and `Beta.Messages.CountTokens` on the SDK's Bedrock client.